# Review Notes: An Analysis Tool Built on Orchestrator-Workers

**Under review:** a Python tool copied from the Claude Cookbook recipe "Orchestrator workers" (December 19, 2024) and pointed at analysis tasks. One orchestrator LLM picks subtasks for each input, and worker LLMs complete them.

**1. Restore the validation (blocking).** This change removes the check on worker responses. Workers may return empty or malformed output, and the recipe's implementation relies on validation to catch and handle those failures. Please put it back.

**2. The prompts still describe marketing copy (blocking).** Adapting the pattern to a new use case takes three edits. Modify the orchestrator prompt so that it guides task decomposition for analysis. Adjust the worker prompts to carry domain-specific instructions. Add context parameters relevant to this application, because nothing about the analysis is currently passed along beyond the task.

**3. Failed workers get one attempt (suggestion).** Validation detects a bad response, and retry logic for failed workers is the enhancement that the recipe proposes on top of it.

**4. Results come back as separate pieces (suggestion).** If users want one combined answer, add a synthesis phase, a step in which an LLM combines the worker outputs. The recipe lists this as a next step, so copying its code does not provide it.

**5. Workers still run in sequence (suggestion).** Parallel worker execution with `asyncio` is the recommended enhancement for better performance.

**6. Try other orchestrator strategies (follow-up).** Experiment with asking for more subtasks or fewer, and compare the results on real analysis inputs before settling on one.